**We have ten OpenTelemetry destinations registered on the Claude API, but four are disabled. That leaves room for four more, right?**

No. An organization can have at most 10 telemetry destinations, and disabled destinations count toward that limit exactly as enabled ones do. With six enabled and four disabled, your organization is already at the maximum. A telemetry destination is the OpenTelemetry endpoint you register with `POST /v1/organizations/telemetry_destinations`, and the cap applies to the organization as a whole.

One related detail when you plan new destinations: a destination created through that endpoint starts in state `enabled`, so you don't need a separate step to switch it on after registering it.